**When Auto mode reviews run on the session's own model**

An administrator of Claude Desktop on 3P may find Auto mode reviews running on the same model that the session uses. This can follow from an `inferenceModels` list that lacks Claude Code's exact ID for Claude Sonnet 5, or from a failed first review request in that session. The ID looks like `us.anthropic.claude-sonnet-5` on Amazon Bedrock, with the prefix of your region, and like `claude-sonnet-5` on a gateway. The component sending it is Claude Code's built-in safety check, which reviews sessions the provider doesn't and defaults to Sonnet 5, apart from some sessions that use a different model.